**Which Zoho Books call gives me the company's country and currency for a month-end close?**

Use `get_organization`. The Zoho Books reconciliation reference for the month-end-prep skill, part of Anthropic's small-business plugin in the knowledge-work-plugins repository, says this connector call returns three locale fields: `country_code`, `currency_code` and `fiscal_year_start_month`. Together they tell Claude where the business is, which currency its amounts are in, and when its financial year begins. The same call can also supply the `organization_id` that every other Zoho Books call requires. `list_organizations` provides that id as well, but the reference singles out `get_organization` as the call that also returns the locale fields.